**Q: Claude Rearview Roadmap Review, November 2026: there was a demo and time for audience questions on the agenda, right?**

Yes, both were part of the announced format. Anthropic said that one launch would get a full demo during "Claude Rearview Roadmap Review: November 2026," shown live so attendees could see how that launch works end to end. The full demo was promised for a single launch rather than for everything reviewed. Anthropic also set aside 15 minutes of open Q&A within the session, which was scheduled for November 19, 2026, from 1:00 to 2:00 PM PT as a look back by the Anthropic product team at what had shipped.